**I always treated "official" MCP extensions as stable by definition. Why was a new lifecycle needed?**

Official status never signaled stability, and that gap motivated SEP-3392 (created 2026-09-25). Under SEP-2133, an Extensions Track SEP was the only gate. Once a Model Context Protocol extension was official, its maintainers could change it at any time without Core Maintainer review, so an implementer could not tell a settled extension from one still being reworked.

Repositories also described maturity in their own undefined words. `ext-auth` used `specification/stable/` and `specification/draft/`, `ext-tasks` labeled its schema snapshots "Stable" and "Development", and `ext-skills` published `specification/stable/`. SEP-3392 responded with defined stages, each stating what implementers can expect.